The developer of a bedtime-story app switched on incremental text for the session's main connection. The lead agent's words now appear as they are generated, but the helper writing chapter two shows no such preview, and she suspects a bug.

This is how previews work in Claude Managed Agents (beta). The `event_deltas[]` parameter lets a connection preview text as the model generates it, and a connection previews only the thread it is reading. The session-level stream, `/v1/sessions/{session_id}/events/stream`, is the primary thread, so a child thread's previews never appear on it.

Each session thread has its own stream at `/v1/sessions/{session_id}/threads/{thread_id}/stream`, and it accepts the same `event_deltas[]` parameter. Take the helper's `session_thread_id` from its `session.thread_created` event, open that thread's stream with the parameter, and the chapter text previews there. Watching two helpers live takes two connections.